Puzzle rooms at an escape-room venue are driven by a small in-house server whose author named the operations `mcp__reset_room`, `ant__send_hint` and `bash`, the last of which triggers a prop hammer. The owner wants an assistant to run them.

A self-hosted sandbox worker in Claude Managed Agents (beta) can serve this MCP (Model Context Protocol) server's tools as custom tools, but all three names break the API's rules. The prefixes `mcp__` and `ant__` are reserved, and a custom tool's `name` cannot match a built-in agent tool such as `bash` or `read`.

Rename each one before declaring it:

| Server's name | Valid name |
| --- | --- |
| `mcp__reset_room` | `reset_room` |
| `ant__send_hint` | `send_hint` |
| `bash` | `swing_prop_hammer` |

The SDK's MCP helpers keep the server's names as they are, so the renaming is your job. The declared `name` must also match the tool that the worker registers.